**`response.choices[0].message.content` in Python calls to Claude**

`response.choices[0].message.content` holds Claude's answer text when the OpenAI Python SDK is used with the Claude API's OpenAI SDK compatibility layer. The `response` object is returned by `client.chat.completions.create`, called on an `OpenAI` client that has a Developer API key and the Claude API base URL. Messages use the `system` and `user` roles.

```python
import os

from openai import OpenAI

client = OpenAI(
    api_key=os.environ.get("ANTHROPIC_API_KEY"),
    base_url="https://api.anthropic.com/v1/",
)

response = client.chat.completions.create(
    model="claude-opus-5-6",
    messages=[
        {"role": "system", "content": "You answer in one sentence."},
        {"role": "user", "content": "What is a hash table?"},
    ],
)

print(response.choices[0].message.content)
```